Kenji runs a small startup's engineering budget and wants one unit price for his team's Claude Code use. He has total spend and token counts from Prometheus, and he asks how to turn them into a per-token figure inside a shell script.

The Claude Code ROI guide in anthropics/claude-code-monitoring-guide does this in its example script `fetch-claude-metrics.sh`. Cost per token is total cost divided by the sum of input tokens and output tokens. The arithmetic is piped to `bc -l`, and the result goes straight into the JSON of the script's `claude -p` report prompt:

```bash
  \"cost_per_token\": $(echo "$TOTAL_COST / ($INPUT_TOKENS + $OUTPUT_TOKENS)" | bc -l)
```

`TOTAL_COST`, `INPUT_TOKENS` and `OUTPUT_TOKENS` are the values the script fetched earlier from Prometheus. The parentheses make the two token counts add together before the division. Only input and output tokens appear in this denominator.